A junior commercial lawyer's last note to the finance director was full of clause references and came back with "what does this mean?" The stakeholder-summary skill in the commercial-legal plugin of Anthropic's claude-for-legal repository lists what Claude should keep out of a business summary.

Section numbers and defined terms in quotes are excluded, and so is the word "notwithstanding." The word "indemnification" is replaced with "they cover us if" or "we cover them if." Risk matrices with colored dots stay out unless this particular stakeholder has specifically asked for them before. The skill also excludes caveats saying the summary isn't legal advice, and its reason is that the stakeholder knows who sent it. Applied to the finance director's note, these rules leave plain sentences about who covers whom and what she needs to do.